A program that expects Claude's tool call at a fixed index of the response content can pick up the wrong block. The reason on Claude Haiku 5.5 is that thinking blocks may come first, which shifts the tool call to a later position in the list. Checking each block's `type` avoids the problem, and the value that marks a tool call is `tool_use`. This Anthropic Python SDK line collects the calls from a `client.messages.create` result named `response`:

```python
tool_calls = [block for block in response.content if block.type == "tool_use"]
```